The effort parameter on the Claude Platform controls how much reasoning the model does on a given call. Anthropic's August 2026 cost guide recommends dialing it down for routing and extraction and turning it up for the final recommendation. The aim is to pay peak rates only on the calls that need them.